Mei is an operations analyst at a regional grocery chain. Her monthly budget review has two parts: commentary that changes with the circumstances, and an actual-versus-plan calculation that must be performed identically each month so that the numbers stay comparable. She wants Claude Cowork to handle the review without the calculation method varying.

The fit is a skill with a script in it. A skill is a reusable folder of files that teaches Claude a specific kind of work. Scripts are small pieces of code inside that folder, which Claude can run for the parts of a process that should happen the same way every time. Typical examples are a variance calculation, a structured comparison, a chart formatter and a doc reformatter.

Mei's variance calculation goes in as a script, while the written instructions in SKILL.md describe the review as a whole.